# Design Note: Two Memory Stores on One Managed Agents Deployment

**Context.** We run a release-notes agent through a Managed Agents deployment, created with `POST /v1/deployments` in the beta Claude API. A deployment is an agent configured to run autonomously, and ours attaches two memory stores through its `resources` array.

**Access modes.** The style store is reference material, so it uses `read_only`, which mounts it as a read-only filesystem. The progress store leaves `access` unset and therefore gets the default, `read_write`. Both `memory_store_id` values have the `memstore_...` form, and both stores belong to our organization and workspace, which the API requires of any attached store.

**Telling the stores apart.** Each attachment has its own `instructions`, limited to 4096 characters. That text is rendered into the memory section of the system prompt, so it reaches the agent as guidance on using that particular store.

```json
{
  "description": "Drafts release notes and tracks what was covered.",
  "metadata": {"owner": "docs-team"},
  "resources": [
    {
      "type": "memory_store",
      "memory_store_id": "memstore_style01",
      "access": "read_only",
      "instructions": "Follow the style rules kept here."
    },
    {
      "type": "memory_store",
      "memory_store_id": "memstore_progress01",
      "instructions": "Record each change you have already written up."
    }
  ]
}
```

**Labels.** The optional `description` (2048 characters at most) says what the deployment does. Ownership goes in `metadata`, which takes arbitrary string pairs: no more than 16, with 64-character keys and 512-character values as the upper limits.

**Monitoring.** We watch `paused_reason` on the deployment object, which is null unless `status` is `paused`. A `manual` reason shows that the pause endpoint was called. An `error` reason shows that a scheduled fire failed with an error that auto-pauses the deployment, for instance `memory_store_archived_error` for an archived store or `environment_archived_error` for an archived environment.